Role prompting means assigning Claude a specific role for a task, such as General Counsel. A reference answer in the evaluation set of the Claude Cookbook's Retrieval Augmented Generation guide (July 2, 2024, written for older Claude 3-era models) held that this technique improves Claude's analysis of legal contracts. With the role context, Claude could identify critical legal issues and risks that it might otherwise miss, and its analysis was more thorough and valuable than without the role.